**Any known-good inputs and outputs for unit testing an Access Transparency leaf hasher?**

Three test vectors exist for Anthropic's transparency log (beta). An entry is a version byte plus the UTF-8 canonical JSON, and its leaf hash is `SHA-256(0x00 || entry)`, shown here in base64. Start from this JSON:

```json
{"accessed_at":"2025-07-08T18:39:58Z","accessor_department":"Trust & Safety","actor":{"email_address":null,"type":"anthropic_actor"},"created_at":"2025-07-08T18:40:00Z","id":"activity_01GPXmAhizavrUuoXNn3tzeA","organization_id":"org_015gtSHLz269eTwgrH8NX5yk","organization_uuid":"25f6429a-3293-49bf-afed-cb312911554b","reason_code":"safety_review","resource_details":{"id":"msg_01HXAMPLE12345678","parent":null,"type":"message"},"type":"anthropic_access","workspace_id":"wrkspc_01PaGUP2rbg1XDh7Z9W1CEpd"}
```

With version byte `0x01`, the hash is `6ro7vTcFq+sYDZiiGvZaFetUIoMSLig3DGDrCKK1HFU=`. With `0x02`, it is `1iKC1LbEakcNTfp8OwW4LtItQu4+/K/pzaDDLVIA5XE=`.

For the third vector, insert `"user_profile_id":"uprof_01H7Z9W1CEpdPaGUP2rbg1XD"` between the top-level `type` and `workspace_id` keys, where it sorts. The resulting JSON has 12 keys and is rebuilt only under version `0x02`, where it hashes to `onAlpkDfdXmHPvbffiTpHAgBacf/mJCzTfNDibDrYp4=`.